The Team Chat 5-Minute Preflight Runbook is a short checklist stored at `skills/team-chat/RUNBOOK.md` in the partner-built Zoom plugin, a Claude plugin for planning, building and debugging Zoom integrations that lives in the GitHub repository anthropics/knowledge-work-plugins. Developers are meant to work through it before starting deep debugging, because it catches the most common Zoom Team Chat integration failures quickly.